# Timeline of Video Subscriptions in a Windows Zoom Video SDK Session

This sequence follows the Canvas API rendering example for Windows in the Zoom plugin's Video SDK skill (`partner-built/zoom-plugin` in `anthropics/knowledge-work-plugins`). The Canvas API has the SDK render video into your window, and each stage below is a callback on a class derived from `IZoomVideoSDKDelegate`. The member `m_videoManager` points to the example's `VideoCanvasManager`, and `g_sdk` is the SDK pointer.

**1. The local user joins.** `onSessionJoin` is where the application subscribes to its own video, by calling `m_videoManager->SubscribeToSelf()`.

**2. Someone's video status changes.** Remote subscriptions belong in `onUserVideoStatusChanged`, and only for users whose `status.isOn == true`. The handler ignores the local user and unsubscribes anyone whose video is off:

```cpp
IZoomVideoSDKUser* myself = g_sdk->getSessionInfo()->getMyself();

for (int i = 0; i < userList->GetCount(); i++) {
    IZoomVideoSDKUser* user = userList->GetItem(i);
    if (user == myself) continue;
    
    ZoomVideoSDKVideoStatus status = user->GetVideoPipe()->getVideoStatus();
    if (status.isOn) {
        m_videoManager->SubscribeToUser(user);
    } else {
        m_videoManager->UnsubscribeFromUser(user);
    }
}
```

**3. A subscription may fail.** Failures arrive through `onVideoCanvasSubscribeFail(ZoomVideoSDKSubscribeFailReason reason, IZoomVideoSDKUser* user, void* handle)`. The example's handler switches on `ZoomVideoSDKSubscribeFailReason_HasSubscribe1080POr720P`, `ZoomVideoSDKSubscribeFailReason_HasSubscribeExceededLimit` and `ZoomVideoSDKSubscribeFailReason_TooFrequentCall`. The last of these, code 6, means that subscription calls are coming too often, and the remedy given is to put `Sleep(200)` between them.

**4. A participant leaves.** `onUserLeave` is the place to unsubscribe from the departing users' video.